Choosing the 1-hour TTL (time to live, the cache duration) for Claude API prompt caching raises the write price from the default's 1.25x base input to 2x. It suits loops that wait on humans between turns and earns its premium only through the misses it prevents. On gaps longer than an hour it costs more than the default. Base the choice on the distribution of start-to-start gaps between requests, not their average, since generation time counts against the TTL. Confirm the multipliers against current pricing.